Whenever a contractor leaves a video-captioning startup, the organization admin hunts through the Claude Console trying to remember which API keys that person held, and can't tell whose traffic is whose.

Two key types added to the Claude Console on August 27, 2026 tie each key to an account. A personal key acts as the person, with that person's permissions, and stops working when they leave the organization. A service account key acts as a service account, with that account's permissions, and stops working when the service account is archived. Admins can more easily track usage for each account and ensure that key usage is legitimate.

Here, each contractor creates a personal key in the Console, and the captioning pipeline runs on a service account key. Workspace API keys remained supported as a legacy option.